**Update Bundle Repositories affects one Bundle, not every grant**

A removal made with Update Bundle Repositories changes the Claude Tag Bundle that you update, and Claude's access may outlast it. A session can write to a repository whenever any one of its Bundles grants write access, even if another Bundle grants read-only access. Bundles that Claude Tag manages count too, such as a channel's own Bundle. A session that's already running also keeps whatever it copied from the repository. The Claude Tag API is in beta and serves Claude Enterprise organizations only.